**Q: Our Datadog org isn't on a US site. Is the Claude Tag connector still an option for us?**

Yes, if you're on the EU, AP1, or AP2 site. Claude Tag's connector list has three non-US Datadog entries: **Datadog (EU)** with the API host `api.datadoghq.eu`, **Datadog (AP1)** with `api.ap1.datadoghq.com`, and **Datadog (AP2)** with `api.ap2.datadoghq.com`. Select the one for your account under Organization settings > Claude Tag > Claude's connectors. Avoid the plain **Datadog** entry, which points at US1; your key works only against its own site.